Merch Maker, a Claude marketplace plugin for designing custom merch, keeps payment out of the conversation. Its listing states that payment and checkout happen securely on merchmaker.ai, never in the chat. The listing also says that Merch Maker never places an order or takes payment on its own. The user is the one who confirms the order and pays, and that happens on the checkout page.